Three meetings into planning, a university's digital services lead still cannot say what has been settled about the Claude Enterprise rollout. Choices get discussed, half agreed, and then reopened because nobody wrote them down in one place. She wants to know which choices matter most and how to capture them.

Claude Academy offers a self-paced course for admins that addresses both needs. Listed as "Make your rollout decisions" on the page "Set up and govern Claude," it covers the five decisions that shape a Claude Enterprise rollout and shows how to record them in a rollout plan. Because the course is self-paced, she can work through it between meetings. She can then bring the five decisions to her group as an agenda and keep the answers in the rollout plan.